# When senior review becomes the bottleneck: the Satispay case

Anthropic's case study of Satispay, an Italian payment network, describes an engineering team whose limit was senior attention. At the time Fabio Rapposelli became Chief Technology Officer in 2025, the team leaned toward earlier-career engineers, and some legacy services in the codebase were hard to maintain. A typical ticket had an engineer orienting in a service they had never touched, drafting a change, and waiting for a senior colleague. That one review did three jobs: it taught, it gated quality, and it transferred context.

Autocomplete-style AI tools had been tried, but they remained in pockets and left the gap unaddressed. Rapposelli explained the mismatch this way: "A junior engineer facing an unfamiliar service needs help understanding the system, not help finishing a line of code."

Reviews figured in his account of why Claude Code did better in Satispay's tool evaluation. Its output, he said, "both the code it wrote and the reviews it produced, was considered best across the board." By his description, Claude's reviews found real issues and explained them, at a level the engineers recognized as genuinely useful.

The case study reported a changed division of labor after adoption. Architecture took up more of the senior engineers' time, and early-career engineers operated far more independently on a codebase that used to slow them down. The team was planning to ship roughly 50% more features in the first half of the year. Rapposelli summarized the direction: "We're moving to a model where the engineer becomes an engineering manager of agents. Individual engineers are operating above their years because the agents close the gap."